**Which scope do I add to my Compliance Access Key so a nightly job can re-attest our Security posture controls?**

No scope does that, because the Compliance API reads attestations and cannot make them. An attestation is a person's recorded statement of how the organization stands on a control, and it has to be entered on the Security posture page in claude.ai Organization settings by someone who is allowed to attest.

Your nightly job can still handle the reading side. With the `read:compliance_org_data` or `read:org_audit` scope, it can call the endpoint for current results and find manual controls rated `not_attested`. With `read:compliance_activities` or `read:org_audit`, it can read attestation activities in the Activity Feed. A person then does the attesting on the page.